A site reliability engineer at a travel startup notices that spans from one workspace show up in two different monitoring tools. He had assumed that each workspace sends its traces to a single place, and he wonders whether something is misconfigured.

This can be the normal behavior. The reference for `anthropic_beta_telemetry_destination`, a data source in the public-beta Anthropic Terraform provider, says that an OpenTelemetry destination belongs to an organization, and each destination states which of the organization's workspaces it covers. A workspace's spans go to every enabled destination that covers it. Two enabled destinations that cover the same workspace therefore both receive its spans.

To confirm, he reads each destination by its `tdst_...` ID and compares two attributes: `state`, which shows whether it receives deliveries, and `workspaces`, which shows what it covers.